**Q: Claude Design and Claude in Chrome: what would a teacher use each for?**

Anthropic presents both to teachers alongside Claude for Teachers, for different jobs. Claude Design is for turning lesson ideas into materials. You describe a handout, slide deck or worksheet, and Claude builds a design draft, which you then edit before sharing what's right for your class. Claude in Chrome is for research without copying and pasting. Anthropic says Claude reads pages on the web in Chrome, pulls the information you need, and compiles it while you work on something else.